**Q: What falls under IP when Claude's product-legal plugin reviews a launch? Only open-source licenses?**

It's broader. The IP (intellectual property) category of the Eight-Category Launch Review Framework, in Anthropic's Product Counsel plugin (`product-legal`), asks whether a launch involves third-party code, third-party content or potentially infringing output. New open-source dependencies are checked for license compatibility: some copyleft licenses create obligations inconsistent with a proprietary product, so the specific license is to be researched. Third-party content such as stock images, fonts and datasets is also checked, along with features whose output could infringe, such as AI generation or user uploads displayed publicly. When a launch has no new dependencies, no content generation and no user uploads, the category is auto-skipped.